A fiction-writing tool tries to spot declined requests by scanning Claude's replies for phrases such as "I can't help with that." The filter misfires whenever a character in a story says those words.

The Claude Messages API gives a direct signal that makes phrase matching unnecessary. Each successful response has a `stop_reason` field explaining why generation stopped, and the value `refusal` means Claude declined to respond. The handling has two steps: read the response's `stop_details` field, then retry the request on a fallback model, meaning another model. The check in Python looks like this:

```python
if response.stop_reason == "refusal":
    print(response.stop_details)
    # Retry the request on a fallback model
```

Requests that enable Resumable Messages, a beta feature in which one turn can span several requests, use that feature's handling of `refusal` instead of these steps.